**Four early mistakes with the Claude Compliance API**

The Compliance API, served under `/v1/compliance/*`, gives security, legal, and compliance teams programmatic access to records of Claude activity. These mistakes come from expecting it, or a nearby feature, to behave differently than it does.

**Treating one successful call as proof that the version header is optional.** When `anthropic-version` is omitted, some endpoints process the request as version `2023-06-01`, while others return a 400 `invalid_request_error`. An empty value, or one that is not an available version, draws that 400 from every endpoint. The fix is one cURL flag on all requests:

```bash
-H "anthropic-version: 2026-10-21"
```

**Expecting it to deny a prompt.** The Compliance API retrieves records after the fact. Real-time control belongs to inference hooks, which send each governed prompt to your organization's AI security server before inference so that the server can deny it.

**Planning on a single key for compliance and analytics.** The Claude Enterprise Analytics API and the Claude Code Analytics API belong to a different family. Their keys differ from Compliance API keys, and provisioning one family does not provision the other.

**Building an ongoing process on the claude.ai audit log export.** This export is separate from the Compliance API and has three limits:

- The lookback window is capped.
- The only output is a CSV download.
- Chat, file, and project content is out of its reach.

Work that runs programmatically on an ongoing basis should be standardized on the Compliance API.